**Continue request retries after a broken stream**

A continue request adds new messages to a message thread, the Claude API beta that keeps a conversation server-side for a short time. If its stream drops before `message_stop`, recovery has two stages:

1. Send the identical continue request again.
2. If that attempt returns `thread_already_continued` or `thread_continue_in_flight`, replay: put the full conversation in a new create request (`"thread": {"type": "create"}`).

The SDK thread helper doesn't perform the retry in stage 1. With a strict tool or a JSON output format, skip the retry and start a new thread that leaves out the response.